**`IZoomVideoSDKBroadcastStreaming*` classes**

Four classes in the Zoom Video SDK for Windows share the prefix `IZoomVideoSDKBroadcastStreaming`. `IZoomVideoSDKBroadcastStreamingController` is the broadcast controller, and `IZoomVideoSDKBroadcastStreamingViewer` is the broadcast viewer. `IZoomVideoSDKBroadcastStreamingAudioCallback` is the broadcast audio callback, and `IZoomVideoSDKBroadcastStreamingVideoCallback` is its video counterpart. The Windows API reference in the partner-built Zoom plugin, part of Anthropic's knowledge-work-plugins repository, groups them under the heading "Streaming".